Someone who joined a qualifying Claude plan only a few days ago has to wait, since new subscribers can claim the included Claude API credits once they have spent 7 days on it. The qualifying plans are Max, Ultra, and Team, provided the subscription remains active and in good standing. People on Pro, Enterprise, or Free plans don't qualify for these credits.